**What a blocked decision looks like in the activity feed**

A `decision` of `"blocked"` appears in the sample activity that the 200 response of `GET /v1/compliance/activities` shows for Anthropic's Compliance API:

```json
{
  "actor": {
    "api_key_id": "api_key_id",
    "ip_address": "ip_address",
    "user_agent": "user_agent",
    "type": "api_actor"
  },
  "decision": "blocked",
  "id": "id",
  "abuse_session_id": "abuse_session_id",
  "created_at": "2019-12-27T18:11:19.117Z",
  "organization_id": "organization_id",
  "organization_uuid": "organization_uuid",
  "type": "abuse_decision_received"
}
```

Activities of this kind record a consequential decision that an external anti-abuse service reported on a sign-in or sign-up attempt. Their type, shown in the last field, is `abuse_decision_received`.